To place a local `SKILL.md` at `skills/review-pr/SKILL.md` inside a Plugin, the upload sets the form part's filename to that path:

```bash
-F 'files[]=@SKILL.md;filename=skills/review-pr/SKILL.md'
```

Repeating this once per file builds the whole version. Alternatively, all the files can be packed into one `.zip` or `.plugin` archive and sent as a single part. Both approaches use the `files[]` field of Create Plugin Version in the Claude Plugins API, which serves Claude Enterprise organizations but not Claude Platform (Claude Console) or HIPAA-readiness organizations.